**One principle for deciding what goes into a Claude API request and what stays out?**

Progressive disclosure. Put in the request what the task requires, and give the model a way to fetch the rest itself. A large reference document can move behind a tool or skill, rarely used tool schemas can load through tool search with `defer_loading`, and a big table can be mounted with the Files API and processed by code execution.

Every one of those techniques has cases where you should skip it. Leave the document in the prompt when most calls consult most of it, since a document in the cached prefix is cheap. Tool search pays once schemas pass roughly 10K tokens and is overhead below that. The sandbox only adds tokens when there is nothing to extract or compute.